**Token counting at the point of intake**

Token counting, applied as an ingestion gate, is the Claude API cost lever for user-supplied input that has no upper bound. An ingestion gate is a check at the point where content enters the application: the submission's size in tokens is measured there, before it becomes part of a request to Claude. The lever fits products in which the users, rather than the developer, determine how much material arrives.